**`strictKnownMarketplaces` and `extraKnownMarketplaces` look like two versions of one Claude Code setting. Can I use either to lock down plugin marketplaces?**

Only `strictKnownMarketplaces` locks anything down. It exists to enforce organizational policy: it goes in managed settings alone, and it blocks the addition of any marketplace that isn't on its allowlist. Because it has the highest precedence, it can't be overridden.

`extraKnownMarketplaces` is a convenience for teams. It can go in any settings file (user, project, local, or managed), and its job is to register marketplaces that are missing from a machine. Settings with higher precedence can override it. Pick the first key to control what users may add and the second to get a marketplace set up for them.